**Q: Beyond the big groups like Webinars and Reports, what smaller categories does the Zoom Meetings API have?**

The Zoom plugin's Meetings API inventory, in the anthropics/knowledge-work-plugins repository, groups operations under 19 tags, and 13 of them have fewer than ten operations. TSP has 8, Polls has 7 and Archiving has 6. In-Meeting Features and Tracking Field have 5 each. H323 Devices, Live streaming and SIP Phone have 4 each. Summaries and Surveys have 3 each, while In-Meeting Apps and Templates have 2 each. PAC is the smallest tag, with a single operation. These counts come from the tag index of an inventory that mirrors the official Zoom API Hub OpenAPI document for Meetings.